A public library's catalogue software gets its bug fixes from a coding agent, and the developer wants a fair trial of four Claude models. She changes only the model name between runs and assumes that every other setting is equal.

One setting is not equal: effort, the level chosen for each request on Claude Platform that trades cost for intelligence. In Anthropic's internal agentic-coding benchmark runs, the models had these defaults:

- Claude Opus 5.5: `medium`
- Claude Sonnet 5.5: `high`
- Claude Fable 5.1: `high`
- Claude Fable 5.2: `high` on the Messages API

Left untouched, her trial pits Claude Opus 5.5 at `medium` against three models at `high`. She can set the effort level explicitly for each run, record it beside the score, and compare the models on cost per completed task rather than per token.